# Lab exercise: inspect an Idira SWA trust domain before federating it to Claude

Idira Secure Workload Access (SWA) issues JWT-SVIDs, short-lived tokens carrying a SPIFFE ID, which Workload Identity Federation exchanges for Claude API access tokens. This lab uses tenant subdomain `acme` and trust domain `prod.example.com`; substitute your own.

**Task 1: confirm the prerequisites.** Verify that a node group in the trust domain gives your workload a SPIFFE ID, that the SWA Agent is running on the workload's host, and that the trust domain's `jwt.token_ttl` is no more than `3600` seconds. Anthropic's default is to reject JWT-SVIDs that last longer.

**Task 2: read the trust domain.** Put a Secrets Manager access token in `TOKEN` and run:

```bash
curl -sS "https://acme.secretsmgr.cyberark.cloud/api/swa/trust-domains/prod.example.com" \
  -H "Authorization: Token token=\"$TOKEN\"" \
  -H "Accept: application/x.secretsmgr.v2+json"
```

Write down `jwt.discovery_endpoints.oidc_discovery_url`.

**Task 3: derive the issuer URL.** Cut `/.well-known/openid-configuration` off the end of that value. With the lab's names, the result is `https://acme.secretsmgr.cyberark.cloud/api/swa/trust-domains/prod.example.com`. A Claude federation issuer receives it as `issuer_url`, alongside `"jwks": { "type": "discovery" }`.

**Task 4: look at the issuer as Anthropic does.** Move to a machine outside your network and send no credentials:

```bash
curl -sS "https://acme.secretsmgr.cyberark.cloud/api/swa/trust-domains/prod.example.com/.well-known/openid-configuration"
```

**Expected results.** The `issuer` field is identical to the URL from Task 3. A follow-up request to the `jwks_uri` URL returns a `keys` value with content in it. Together these show that Anthropic can fetch the trust domain's public keys. A failure of either request points to an issuer that Anthropic can't reach.